**Two different messages for a bad `after_id`?**

While testing my Claude Compliance API client with junk paging values, I noticed the wording changes between endpoints. Are these separate errors?

**Answer:** Both are a 400 `invalid_request_error`, and both mean an `after_id` or `before_id` pagination cursor couldn't be decoded. On the Activity Feed, a value that is neither a cursor the API issued nor a well-formed activity ID gets echoed back:

```text
Invalid activity_id format: 'activity_invalid123'
```

The chat and chat message endpoints name the parameter instead:

```text
Invalid pagination cursor for 'after_id'
```

In code, match on the status and `error.type`, since message text might be reworded. The remedy is identical for both: pass the `first_id` or `last_id` from the previous page.